A platform engineer at a logistics firm has the training examples in Amazon S3 and wants to start training Claude from a Python script. In the Claude Cookbook's August 2024 tutorial on finetuning Claude 3 Haiku on Amazon Bedrock, the call for this is `create_model_customization_job` on the `boto3` `bedrock` client:

```python
bedrock = boto3.client(service_name="bedrock")

bedrock.create_model_customization_job(
    customizationType="FINE_TUNING",
    jobName=job_name,
    customModelName=custom_model_name,
    roleArn=role,
    baseModelIdentifier=base_model_id,
    hyperParameters={
        "epochCount": f"{epoch_count}",
        "batchSize": f"{batch_size}",
        "learningRateMultiplier": f"{learning_rate_multiplier}",
    },
    trainingDataConfig={"s3Uri": f"s3://{bucket_name}/{s3_path}"},
    outputDataConfig={"s3Uri": output_path},
)
```

She defines the variables beforehand. `role` is her AWS service role ARN, and `base_model_id` is the ARN of the foundation model to train. `trainingDataConfig` locates the JSONL dataset, while `outputDataConfig` points to an S3 output path such as `f"s3://{bucket_name}/finetuning_example_results/"`.